To give a Claude Code session a fresh SVN working copy as its isolated directory, you need a command that does three things: pull the name out of the JSON arriving on stdin, check out the code, and print the resulting path so Claude Code can work there. The command below uses `jq` for the name and sends `svn` output to stderr before echoing the directory. It goes in `settings.json` under the `WorktreeCreate` hook:

```json
{"hooks": {"WorktreeCreate": [{"hooks": [{"type": "command", "command": "bash -c 'NAME=$(jq -r .name); DIR=\"$HOME/.claude/worktrees/$NAME\"; svn checkout https://svn.example.com/repo/trunk \"$DIR\" >&2 && echo \"$DIR\"'"}]}]}}
```